**Q: My model ID is hard-coded right where the API call happens. I assume I'll have to change that before running the sweep in the eval-audit-and-sweep skill?**

You assume correctly. The skill, from Anthropic's "Picking the Right Model" workshop, has two phases: an audit of the eval, then a Phase 2 sweep across models and inference parameters. Its audit checklist says that if the model ID is buried in the call site rather than passed in, the sweep will need a refactor first. Surface `model` as a top-level argument to whatever entrypoint runs the eval. Ideally, expose temperature, reasoning/thinking settings and the output-token cap the same way.